**Q: Before I block out an afternoon for Linked billing setup, what does my account and organization need to qualify?**

Check two things about your Claude organization. First, your role: setting up an app for Linked billing (in beta on the Claude API) takes the Admin role for every step, not just for creating the app. Second, how your organization pays for its API usage: it must pay Anthropic directly, with either prepaid credits or invoiced billing. If your organization is billed through a cloud marketplace, it can't bill customers with Linked billing. Your back end also needs an identity provider that can issue it short-lived tokens through Workload Identity Federation.